**I figured the ZDR and HIPAA limits of Claude Managed Agents only touch `/v1/sessions`, since that's where conversations live. Are agents and environments treated differently?**

No, the same data-handling terms cover three endpoints: `/v1/agents`, `/v1/sessions` and `/v1/environments`. Claude Managed Agents, which is in beta, is not eligible for HIPAA, and that applies to all of its sub-features, session threads included. It is also not eligible for zero data retention (ZDR). The single ZDR exception is self-hosted Managed Agents under Legacy ZDR, and that exception concerns ZDR only; the HIPAA status stays "not eligible." Sessions are stateful resources whose transcripts persist until you delete them.